**Q: Is it true that some Rakuten employees run several agents at once, more or less like a manager running a team?**

Yes, that is how Yusuke Kaji, General Manager of AI for Business at Rakuten, described it in a Q&A with Anthropic on Claude Managed Agents. He said colleagues managed teams of agents "the way a strong leader guides a team." One colleague regularly spawned multiple agents in parallel, assigning market research to one and data analysis to another. Meanwhile that person reviewed the outputs that long-running agents had generated overnight, gave concrete feedback in real time and coordinated all the results into a final deck.